**Q: What does one iteration of hill-climbing a Claude app on an eval look like? And if an agent drives it, can it add cases or spend more when that seems useful?**

Each round has four steps in order: analyze, apply, run, record. Two rules are non-negotiable throughout the loop. First, only transcripts from the train split are ever read. Train is the subset of cases set aside for studying failures, while the held-out test cases are scored but not opened. Second, neither the eval set nor the budget changes without going back to the app owner for approval. An agent driving the loop therefore has to ask before adding cases or raising spend.